**When a provider-only allowlist is not enough for Claude Code**

Running Claude Code on a cloud provider or gateway moves model traffic and authentication away from Anthropic's hosts, which can suggest that only the provider or gateway must be reachable. One setup breaks that assumption. Developers signing in to their organization need a set of Anthropic hosts in addition, whenever the organization has configured its provider or gateway in the Enterprise Admin Console.